The tax-season-organizer skill, part of Anthropic's small-business plugin, tells Claude not to auto-merge payees just because their names sound similar. Its illustration is "Bob Smith" and "Robert Smith Design LLC," which could be different people or one person's sole proprietorship and LLC. The skill instead has Claude flag likely duplicates for human review, showing each payee's amount along with the combined total and asking for confirmation before filing.